The research-agent server in Anthropic's claude-cookbooks repository (`claude_agent_sdk/hosting/`) has no authentication by default. Its README warns that the server "MUST sit behind a gateway/proxy" that does two things: it authenticates callers, and it forwards only the session_ids (the identifiers in `/sessions/{session_id}/messages`) that belong to the authenticated caller. The README also says not to expose port 8000 to the internet directly.